Capital letters, dots or a trailing hyphen in a bucket name get rejected when you set up Amazon S3 storage for Claude's Enterprise Frontier Safeguards (EFS) with Terraform. The name must run 3 to 63 characters of lower-case letters, digits and hyphens, with a letter or digit at both ends, which the `bucket_name` validation enforces:

```hcl
condition = can(regex("^[a-z0-9][a-z0-9-]{1,61}[a-z0-9]$", var.bucket_name))
```

Dots and underscores are allowed in `organization_id` (1 to 128 characters, lower case, same rule for the ends). A non-empty `user_profile_id` starts with `uprof_` followed by 1 to 58 letters, digits or underscores, and `region` needs an AWS region name like `us-east-1`.